# Permissions and blocked actions in Claude Code 2.1.268

A permission system has two jobs: deciding which actions may run, and explaining the outcome when one is stopped. The Claude Code 2.1.268 changelog records changes to both.

On the deciding side, the release narrowed the reach of `WebFetch` rules. A deny rule blocks an action and an ask rule gates it behind a prompt. Plain `WebFetch` deny and ask rules no longer apply to reads and updates made by the Artifact tool. To block or gate those, write an `Artifact` rule or the domain-scoped rule `WebFetch(domain:claude.ai)`.

The Artifact tool also became stricter in one setting. In local Cowork sessions set to skip all approvals, it now refuses a local file that lies outside the session's folders or behind a symlink. Previously it read such a file without asking.

On the explaining side, denials in auto mode carry more information. The message Claude receives names the rule that blocked the action. It also asks Claude to try a safer method and to finish unrelated work before stopping to ask the user.

Claude Tag, which works in Slack, received a parallel improvement aimed at the person reading its reply. When an action is blocked, Claude now says which of three causes stopped it: a permission check, its own decision to confirm first, or missing access. Claude Tag also replies faster by running read-only lookups, such as searching Slack, reading a thread or finding people, several at once.